A refreshed token placed inside a tool's description makes the definition differ from the one sent earlier, so Claude API thinking blocks replayed afterward fail verification with `tool_schema_changed`. Dates, versions and live listings do the same, which is why definitions are stored once per conversation and resent unaltered. When the text really must change, there are two paths. Offering it under a fresh tool name needs no inline-tools beta. Keeping the name requires appending a `tool_addition` that holds the new definition, which is available only under the `inline-tools-2026-09-15` beta.